**Self-test: predict the preserved-thinking result on Claude Mythos 5.2**

An agent on Claude Mythos 5.2 has six assistant turns with thinking A, B, C, D, E and F. Adjacent thinking blocks inside one turn count as one. Under preserved thinking, the Claude API checks each replayed block against the conversation that produced it. Text and tool calls are unchanged unless stated.

**1. The client sends C, D and E.** Accepted. A run was dropped from the front and another from the back, leaving a contiguous window, the only shape the check allows.

**2. The client sends A, B, D, E and F.** Rejected. C came out of the middle, so D fails, and E and F fail with it. Reordering blocks is refused in the same way.

**3. The client drops A, the model then produces G, and a later request restores A.** Restoring A invalidates G, which was produced while A was missing. Removal is permanent.

**4. Server-side threshold compaction runs after C, and the client then edits the `system` prompt.** The compaction is harmless: server-side compaction and context editing are the preferred ways to shrink a history, and the check on `messages` restarts after the compaction block. The prompt edit is still a mismatch, because `system` and `tools` remain checked. After that block, a front drop starts with D, the oldest block following it.

**5. The user forks after D, and the fork replays everything up to D unchanged.** The thinking is kept. Had the fork altered that history, reasoning could not come along, and the new conversation would need to start from a summary.